**Q: I assumed any ordinary Zoom user account could pull usage reports as long as it has a valid token. Is that right?**

Not according to the "Usage Reporting & Analytics" guide in the partner-built Zoom plugin from Anthropic's `knowledge-work-plugins` repository. It lists two prerequisites for Zoom's reporting APIs: an admin or owner account, and the `report:read` scope. A token is still part of every call, because the guide's example requests authenticate by sending the access token in an `Authorization: Bearer {accessToken}` header:

```bash
curl -X GET "https://api.zoom.us/v2/report/meetings/{meetingId}/participants" \
  -H "Authorization: Bearer {accessToken}"
```

Its JavaScript examples set the same header through axios. Check the account type and the scope first, then send the bearer header.